# Worked example: one runtime ARN, built three ways

An AgentCore runtime ARN identifies the runtime by region, AWS account number and runtime ID. Anthropic's archived `riv2025-long-horizon-coding-agent-demo` hardcodes parts of this ARN in several files, and its LEARNINGS.md gives a fix suited to each.

**In the Makefile, for `bedrock_entrypoint.py`.** That script falls back, in three places, to an `AGENT_RUNTIME_ARN` containing the original author's account and runtime ID. The effect is a wrong Runtime ARN in the "Agent Session Started" GitHub comment, which LEARNINGS.md calls "Cosmetic only, but confusing." The remedy defines the value once:

```makefile
AGENT_RUNTIME_ARN = arn:aws:bedrock-agentcore:$(CF_REGION):$(AWS_ACCOUNT_ID):runtime/$(AGENT_RUNTIME_ID)
```

It is added as a runtime environment variable to the `launch` and `update-runtime-env` targets, and the fallback strings are removed.

**In shell, for `agent-builder.yml`.** Region and agent ID come from GitHub Actions repository variables: `AGENTCORE_AGENT_ID` moves to `Settings → Variables → Actions`, and `us-east-1` gives way to `${{ vars.AWS_REGION }}`. The account number can be a repository variable named `AWS_ACCOUNT_ID`, or it can be derived at runtime as in the first line here:

```bash
AWS_ACCOUNT_ID=$(aws sts get-caller-identity --query Account --output text)
```

```bash
--agent-arn "arn:aws:bedrock-agentcore:${{ vars.AWS_REGION }}:${AWS_ACCOUNT_ID}:runtime/${{ vars.AGENTCORE_AGENT_ID }}"
```

**In Python, for `stop-agent-on-close.yml`.** The step receives `AWS_ACCOUNT_ID` and `AWS_REGION` through `env:`, and the inline script reads all three parts from the environment:

```python
AGENT_ARN = f"arn:aws:bedrock-agentcore:{os.environ['AWS_REGION']}:{os.environ['AWS_ACCOUNT_ID']}:runtime/{os.environ['AGENTCORE_AGENT_ID']}"
```

The hardcoded default for `AGENTCORE_AGENT_ID` is dropped so that its absence fails loudly, and the `bedrock-agentcore` boto3 client switches to `os.environ['AWS_REGION']` as well.